Whether a lead has replied, opened email, visited the site or been contacted many times tells the lead-triage skill in Anthropic's small-business plugin how engaged that lead is. Replies come from the HubSpot field `hs_sales_email_last_replied`. Opens, counted only when within 30 days, come from `hs_email_open`. Site visits are read from `hs_analytics_last_visit_timestamp`, and outreach volume from `num_contacted_notes`. How old the lead is matters for urgency instead, and that age is taken from `createdate`.